Claude Opus 5.5 has a base price of $4 / MTok for input and $20 / MTok for output, where MTok means one million tokens. Requests sent through the Batch API receive a 50% discount, and it applies to input and output alike. Batch usage of Claude Opus 5.5 therefore comes to $2 per million input tokens and $10 per million output tokens.